Tired of unknown traffic, the founder of a two-person real-estate data company tells her developer to let only Anthropic's addresses reach their no-login MCP server and drop the rest. It sounds to her like a simple firewall chore.

The abuse-protection reference in the `build-mcp-app` skill of Anthropic's `mcp-server-dev` plugin calls hard-allowlisting Anthropic IPs a product decision. The ranges `160.79.104.0/21`, `153.61.216.0/21` and `2607:6bc0::/48` carry claude.ai web traffic. Claude Desktop, Claude Code and every other MCP host connect directly from the user's machine, so blocking everything outside those ranges locks them all out.

The reference advises using the CIDRs to tier rate limits, not to gate access, unless claude.ai-only is an explicit goal. Tiering means a shared bucket for Anthropic's ranges and per-IP buckets for other callers. The founder has to decide whether she wants a claude.ai-only product. If she does not, the developer tiers the limits.